A chart of web searches per user may step up at November 17, 2026 (UTC) partly because of a counting change. Days from that date on include searches from tools that were previously skipped, mostly in Chat and Cowork unified, while prior days keep their old numbers. Values saved earlier for the affected days can differ on a new pull. The field is the top-level `web_search_count` of List User Activity in the Claude Enterprise Analytics API, and the fix was reported on November 23, 2026.